Modeling infrastructure as a state machine, an engineer at a drone-photography marketplace draws a "detach" arrow that returns the company's encryption key to its starting point. The arrow has to be erased.

On Claude Platform, customer-managed encryption keys (CMEK) let a customer hold the key in its own key management service (KMS). A key begins as Not attached. Attaching it to a workspace moves it to In use, the state in which Claude reads and writes the customer's data. An attached key can't be removed or replaced, so nothing leads back to Not attached.

Two arrows do leave In use. Disabling the key or removing Anthropic's access leads to Unavailable, where requests fail, and re-enabling the key or restoring access leads back. Deleting the key, from either In use or Unavailable, leads to Deleted, where Anthropic can't recover the data.